**`Memories.Get` for Bedrock memory stores (Anthropic Go SDK, beta)**

`client.Beta.Bedrock.MemoryStores.Memories.Get` retrieves a single memory from a Bedrock memory store. It is a beta method in the Anthropic Go SDK, and it maps to `GET /v1/memory_stores/{memory_store_id}/memories/{memory_id}`. Its arguments are a context, the memory's ID as a string, and an `anthropic.BetaBedrockMemoryStoreMemoryGetParams`. It returns `*anthropic.BetaManagedAgentsMemory` and an `error`.

```go
client.Beta.Bedrock.MemoryStores.Memories.Get(
    ctx context.Context,
    memoryID string,
    params anthropic.BetaBedrockMemoryStoreMemoryGetParams,
) (*anthropic.BetaManagedAgentsMemory, error)
```